**Remote browser (Claude SDK browser toolset)**

A remote browser, for the beta browser toolset in the Claude Python and TypeScript SDKs, is a browser that does not share a filesystem with the process running the SDK. Examples include a browser in another container, one reached at a DevTools URL, and one supplied by a hosted browser service. Three checks still run in your own process with such a browser: the URL policy, request interception, and `confirm`, the approval callback that the SDK calls before a tool call runs.